**Q: I maintain both our MCP servers and our Claude skills, and I keep dithering over where a given instruction should live. Is there a rule of thumb?**

Anthropic gives one in "Extending Claude's capabilities with skills and MCP servers." Instructions in a Model Context Protocol (MCP) server cover how to use the server and its tools correctly. Instructions in a skill cover how to use them for a given process or in a multiserver workflow.

Salesforce is the article's example. A Salesforce MCP server might specify query syntax and API formats. A skill would specify which records to check first, how to cross-reference them against Slack conversations for recent context, and how to structure the output for the team's pipeline review.